**Decision guide: which Claude Code setting to change**

Claude Code offers a model setting, which picks the Claude model, and an effort level, which controls how much work Claude does on a request. The guidance below comes from Lydia Hallie's July 7, 2026 article on claude.com about choosing between them.

**Before starting work**

- *Is the task fairly routine?* Choose a smaller model.
- *Is the task complex or ambiguous?* Choose a larger model. Hallie confirms the common expectation that larger models like Claude Fable 5 give smarter output than Claude Sonnet, and she cites industry-standard benchmarks showing that Anthropic's largest models are more capable.
- *Unsure about effort?* Begin with the default effort level for whichever model is selected. Tune it as a general preference that reflects the type of work one does, not as a choice remade for each task.

**After a wrong result**

Look at how the failure happened.

- *Claude had all the pertinent context, clearly tried, and still got it wrong.* That is a signal to pick a more capable model. Both conditions are part of the signal: the context was complete and the attempt was real.
- *Claude skipped a file, did not run the tests, or bailed on a refactor partway through.* Pick a higher effort level.

The second branch follows from what effort does. At a higher level, Claude takes more actions such as reading files, running tests and double-checking before it comes back to the user, and those are the steps that went missing. At a lower level, it prefers asking for additional context over spending tokens to figure something out independently.